**Q: I've been reading through the Clinical Trial Forecast skill and saw MAX_CLAIMS. Is that a fixed number hard-coded in the extraction prompt, with claims listed in report order?**

Neither part holds. In the Clinical Trial Forecast skill from Anthropic's `anthropics/life-sciences` repository, MAX_CLAIMS stands for the number given in the brief for the claims step, the step that extracts checkable claims from the forecast report. The prompt itself states no figure. It caps the output with this instruction: "Up to MAX_CLAIMS claims, most decision-relevant first." The list is ordered by how much each claim matters to the decision, and it may be shorter than the cap.